The developer of a theater lighting-cue assistant on Claude Fable 5.2 learned that a message adjusting Claude's reasoning level can sit anywhere. She opens `messages` with it, directly beside an operator instruction:

```json
{"role": "system", "content": [], "output_config": {"effort": ...}},
{"role": "system", "content": "Number cues from 100."}
```

In the Claude API, per-message effort (beta `mid-conversation-output-config-2026-07-01`, platform support varies) is exempt from placement rules only while it stands alone. Next to a system message with content, both are bound by the rules for mid-conversation system messages. Such a message cannot be `messages[0]`, must follow a `role: "user"` message or an `assistant` message ending in server-tool use, and must be last or be followed by an `assistant` turn.

The opening instruction belongs in top-level `system`. The effort message, then alone, should be added after everything already sent and left there.